Getting companies and individual workers to be proficient, confident and effective with AI is the work of an AI workforce transformation firm that Anthropic profiled in a Claude Platform customer case study. The firm is small, operates in professional services, is located in North America, and relies on Claude for this work. Its name is Section.